Checkpoints in Claude Code are restore points for the files Claude edits, and three common development situations make good use of them. When exploring alternatives, you can try several implementation approaches and still have your starting point to return to. When recovering from a mistake, you can quickly undo a change that introduced a bug or broke functionality. When iterating on a feature, you can test variations and revert to a working state. Run `/rewind` to open the menu that restores a checkpoint. Files changed only by Bash commands aren't tracked.